**Q: My parser reads `effort` from the Claude Managed Agents create response as a plain string and chokes. I only passed `model="claude-opus-5-6"`. What shape is it really?**

An object with a `type` key. Claude Managed Agents (beta) fills in defaults for the `model` fields you omit, and an example agent created on `claude-opus-5-6` with neither effort nor speed specified comes back with this `model` value:

```json
{
  "id": "claude-opus-5-6",
  "effort": { "type": "medium" },
  "speed": "standard"
}
```

Read the level from the `type` key inside `effort`, which is `medium` here. `speed` is a plain string, `standard` in this case. Also note that `model` itself is returned as an object even though you sent a string.